Ranking savings opportunities on the Claude API is still possible with no published measurements at hand. An auditor can say that one lever, prompt caching for example, is expected to matter more for a workload than another, without attaching a percentage or a dollar amount. This figure-free sizing is known as relative buckets. It is the method to use when Anthropic's current Cost Optimization page, where the measured expectations are published, is out of reach, and it is preferred over numbers recalled from memory.